**Four things to tell Claude about your own tool**

To call a tool you built, Claude is given several pieces of information, each with its own field in the Claude API. What the tool is called goes in `name`: 1 to 128 letters, digits, underscores or hyphens, per the regex `^[a-zA-Z0-9_-]{1,128}$`. Purpose, timing and behavior go in `description`, as detailed plain text. The parameters it expects are expressed as a JSON Schema object in `input_schema`. Sample input objects may be added as an array in `input_examples`, which is optional. These fields make up a user-defined tool definition.